A developer on a Claude Team or Enterprise plan who has built an MCP server needs an Owner to send it in for listing. On other paid Claude plans, the person can submit it directly. A paid plan is the baseline in every case, and there are further requirements about role and organization. These are the rules for who can submit to the Connectors Directory, Claude's catalog of MCP servers.